**`output_format` and `ResultMessage.structured_output`**

`output_format` is a Claude Agent SDK option that takes a JSON schema. With it set, the agent's reply arrives on `ResultMessage.structured_output`, already shaped to that schema. The pairing suits scheduled agents whose consumers are programs reading a JSON object by field. In Python, a schema is a plain dictionary, such as this one describing a single review finding in the Claude Cookbook scheduled repository reviewer:

```python
FINDING_SCHEMA = {
    "type": "object",
    "properties": {
        "id": {"type": "string"},
        "file": {"type": "string"},
        "summary": {"type": "string"},
    },
    "required": ["id", "file", "summary"],
}
```